**Chat capability after the chat and Cowork deprecation date**

Chat becomes the custom role capability that decides access to unified Claude once a Claude Enterprise organization passes its deprecation date for the separate chat and Cowork experience, if it has one. Unified Claude is the experience that combines chat and Claude Cowork. To keep a member off it after that date, remove Chat from all of their custom roles, which removes their chat access entirely. Custom roles can still be used to limit connectors, scheduled tasks, Computer access, and Claude in Chrome.